**Long document in the opening request: which block do I mark?**

*My first request on a Claude message thread holds a big manual and then a short question. I'd like to experiment with cache placement as the chat goes.*

Decide before you send it. With message threads (beta on the Claude API), a `cache_control` breakpoint can't be moved or removed afterward, because a continue request can't send an earlier message again.

Position matters in the create request, the one with `"thread": {"type": "create"}`. A breakpoint on a message block before the last one, such as the manual, keeps working on every later turn. A breakpoint on the last block of a request's `messages` writes the cache on that request. To cache each new turn as well, send a breakpoint on every request.